**Our mark is registered in one class and the other side is using it in a different class. Can the ip-legal cease-desist letter just leave that mismatch out?**

It should not. The cease-desist skill in the ip-legal plugin of Anthropic's claude-for-legal repository has a drafting rule of "No overbroad assertions," and it uses this exact situation as its example. When the registration is in one class and the accused use is in another, the letter should say so and not pretend that the registration covers both.

The skill's stated reason is risk to the sender: overbroad cease-and-desist letters are evidence of bad faith and can support §43(a)(1)(B) or Rule 11 exposure.